**Q: Our company has several Slack workspaces under one Claude organization. In a channel shared between them, Claude replies but ignores the repos and instructions we set up. Is that a bug?**

That is expected behavior. When all the workspaces sharing a channel belong to one Claude organization (the account a company sets up for Claude), and an admin hasn't turned Claude off for these channels, Claude Tag replies using only the organization's default access and settings. Repositories, instructions, and memory set up for that channel or its workspaces don't apply, and Claude posts a notice in the thread explaining this from time to time. Where guest access is restricted, the guest check applies first: by default, Claude is off in channels that include guest accounts.